To save typing, an administrator at an agriculture department entered `intranet` and `*.gov` as the hosts that Claude's tools may reach, expecting to cover the internal site and every government domain. Crop inspectors report that Claude Desktop still cannot fetch pages from either.

Both entries are in forms that Claude Desktop ignores in the Claude for Government **Allowed network hosts** list: a name with no dot, such as `intranet`, and a wildcard for a top-level domain, such as `*.gov`. The fix is to open **Allowed network hosts** under **Sessions and access** on the **Config** page and list each full domain name along with its subdomains:

```
example.gov
*.example.gov
```

She repeats the pair for every domain the inspectors need, within the list's limit of 200 entries.